**Azure `provider_config` fields for CMEK**

An `"azure"` `provider_config` describes an Azure Key Vault key with three fields: `vault_uri` holds the vault URI, `key_name` holds the key name, and `tenant_id` holds the vault's tenant ID. Passing it to the Claude Platform Admin API registers the key as an external key for a customer-managed encryption key (CMEK). The Python SDK call follows.

```python
client = anthropic.Anthropic()

external_key = client.organization.external_keys.create(
    display_name="<friendly-name>",
    geo="us",
    provider_config={
        "type": "azure",
        "vault_uri": "https://<vault-name>.vault.azure.net/",
        "key_name": "<key-name>",
        "tenant_id": "<tenant-id>",
    },
)
```